**`anthropic-version` header on Delete Invite**

The `anthropic-version` header is accepted by Delete Invite (`DELETE /v1/organizations/invites/{invite_id}`), the Claude API's beta organization endpoint that deletes a pending invite. Its value is a string, and the header is optional for this endpoint. The example request in the Claude API reference includes it with the value `2026-10-21`, written in curl as:

```bash
-H 'anthropic-version: 2026-10-21'
```